**Lookalike errors in Claude Managed Agents, in pairs**

Some failures from Claude Managed Agents endpoints (beta, `anthropic-beta: managed-agents-2026-04-01`) resemble each other closely enough to be handled wrongly. Each pair below has one question that separates it. The names in code font are values of `error.type` in the response body.

**401 or 403?** Ask whether the API key itself is usable. `authentication_error` (401) means that no key arrived or that the key is invalid. `permission_error` (403) means that the key is not permitted to perform this operation.

**429 or 529?** Ask where the pressure comes from. With `rate_limit_error` (429), the caller has sent too many requests, and the rate limit headers say when another attempt makes sense. With `overloaded_error` (529), the service is temporarily overloaded, and the prescribed response is a retry with backoff. Both end in a retry, but the delay comes from headers in one case and from a backoff schedule in the other.

**529 or 500?** These are the two 5xx types documented for the product. Ask whether the response reports overload or a fault. `api_error` (500) is an internal server error, and `overloaded_error` (529) is the temporary overload just described.

**A 409 status or a familiar message?** Ask which one code can rely on. Suppose a script updates an agent and passes a `version` that has since gone stale. The request conflicts with the agent's current state, and the API returns `conflict_error` with status 409. A handler that searches `message` for a remembered phrase can stop matching when the text changes. A handler that compares the status with 409 is the correct way to detect the conflict.